To give a spend-cap error its own handling in the Claude Python, TypeScript, or C# SDK, check the class for that error code ahead of the general 429 class. A broader class catches its subclasses, so it has to come second. In C#, with `SendRequest()` as the application's own API call:

```csharp
try { SendRequest(); }
catch (Anthropic.Models.AnthropicEnforcedSpendLimitReachedException) { /* spend cap */ }
catch (Anthropic.Exceptions.AnthropicRateLimitException) { /* other 429s */ }
```

Python puts `anthropic.EnforcedSpendLimitReachedError` before `RateLimitError`, and TypeScript does the same with `Anthropic.EnforcedSpendLimitReachedError`.